Removing the last installation of a Claude Code plugin normally erases three things: its options, its secrets and its data directory at `~/.claude/plugins/data/<id>/`. The directory can survive without being asked for, as when a second installed plugin uses that folder because the two IDs differ only in letter case. To retain it on purpose inside a session, choose **Yes, uninstall and keep its data** when `/plugin` asks about the data. From the shell, pass `--keep-data` to `claude plugin uninstall`.